**Can I put a whole book in the prompt without slowing Claude's replies?**

*I'd love to let readers ask questions about a long illustrated manual and some podcast transcripts. I figured sending the full text with each Claude API request would make responses crawl. Do I have to trim it?*

Prompt caching is designed for this case. It lets the API resume from a prompt prefix it has already processed, so you can include complete long-form material, images too, without increasing response latency.

Embed the entire document or documents in the prompt and let users ask about them. The approach applies to books, papers, documentation, podcast transcripts and other long content, and it turns a knowledge base into something interactive. In the Messages API, enable it with `cache_control` and keep the material identical between calls.